A developer who wants no up-front reasoning from Claude together with effort above `high` can't have that combination on several models. On the Messages API, Claude Sonnet 5.5 (`between_tools`), Claude Haiku 5.5 (`disabled`) and Claude Opus 5 (`disabled`) turn thinking off only at `high` or a lower level. The effort level also needs to be chosen at the start, since these models don't allow it to be changed mid-conversation. Both rules make up the effort limit on turning off thinking.